**`MessageParam(...)` is no longer callable in the `anthropic` Python package v2**

`MessageParam` in the Anthropic Python SDK went from a single `TypedDict` in v1 to a union of role types in v2. Calling it, or `BetaMessageParam`, raises a `TypeError`, and a type checker flags the call. An annotated dict takes its place:

```python
# Before
message = MessageParam(role="user", content="Hello")

# After
message: MessageParam = {"role": "user", "content": "Hello"}
```

Subclassing either name fails with a `TypeError` as well; subclass a role type like `UserMessageParam`.